`Scope` is the wrapped string among the refresh settings of a new MCP OAuth credential in a Claude Managed Agents vault. In the Go SDK it lists scopes separated by spaces, as in `anthropic.String("channels:read chat:write")`. It belongs to `anthropic.BetaManagedAgentsMCPOAuthRefreshParams`, whose `TokenEndpoint`, `ClientID` and `RefreshToken` fields take plain strings instead. The excerpt below leaves out the `TokenEndpointAuth` field.

```go
Refresh: anthropic.BetaManagedAgentsMCPOAuthRefreshParams{
    TokenEndpoint: "https://slack.com/api/oauth.v2.access",
    ClientID:      "1234567890.0987654321",
    Scope:         anthropic.String("channels:read chat:write"),
    RefreshToken:  "xoxe-1-...",
},
```